`--scope "org:admin"` replaces `--admin` in the `ant` CLI login when an admin sign-in to a Claude Console organization fails with `This organization doesn't allow signing in without an API key`. Rerun the sign-in commands with the substitution:

```bash
unset ANTHROPIC_API_KEY
ant auth login --profile admin --scope "org:admin"
export ANTHROPIC_AUTH_TOKEN=$(ant auth print-credentials \
  --profile admin --access-token)
```

A token obtained this way manages the organization, but it can't call Claude.